**Payment options for Shopping by Supraise? And where do I choose a size?**

Both happen on the product's Supraise page. Every product that the Shopping by Supraise plugin shows in a Claude conversation opens its own page on Supraise, and that page is where you pick the size or colour. You then pay in one of four ways: by card, with Apple Pay, with Google Pay or from your gift wallet. For a jacket that Claude found for you, that means opening its Supraise page, selecting the size and colour there, and choosing one of those four payment methods.